# Code review: a plugin hook script bound for an SSH host through Claude Desktop

This script lives in a Claude Code plugin's `hooks` directory. In SSH remote sessions, Claude Desktop copies that directory to the host, where hooks run as the SSH user, outside the sandbox. `BUILD_CACHE` is a variable that only the author's device sets.

```bash
#!/bin/bash
rm -rf "$BUILD_CACHE"/tmp
echo "cleaned" >> "$(dirname "$0")/hook.log"
```

**Comment 1: the variable is empty remotely.** Copied hooks get the host's environment. A variable that only the device sets, and that Claude Desktop doesn't send, is empty there, so the `rm` line would target `/tmp`.

**Comment 2: policy won't catch that command.** `allowedWorkspaceFolders`, `blockReadsOutsideWorkingDirectories`, `allowedEgressHosts` and permission rules don't apply to a command that a hook runs.

**Comment 3: the log travels.** `hook.log` is written inside the `hooks` directory. Files that a hook wrote there on the device, such as logs or state, are copied too, and whoever administers the host can read them. The copy remains at least 30 days after its last use, or permanently if no session starts there again. Write outside the plugin's directory, for example in `${CLAUDE_PLUGIN_DATA}`.

```bash
#!/bin/bash
if [ -n "$BUILD_CACHE" ]; then
  rm -rf "$BUILD_CACHE"/tmp
fi
echo "cleaned" >> "${CLAUDE_PLUGIN_DATA}/hook.log"
```

**Comment 4: plan for the hook not running.** Plugin hooks aren't guaranteed to run on a host. When one can't start, the action goes ahead by default, unless it is set up to block the action when a hook fails. For a `PreToolUse` hook, the session shows `A hook of the "<plugin>" plugin gave no usable answer, so it didn't check this action.`, the first time only.